**Q: I've got a heavy validation check I don't want running all the time. I assume a hook toggled by a marker file suits that?**

It does. The plugin-dev hook-development reference, in Anthropic's claude-plugins-official repository, calls these temporarily active hooks: Claude Code hooks whose script exits immediately unless a flag file, such as `.enable-security-scan` in its example, exists. Performance-intensive checks that should run only when needed are one of the four uses it recommends. The other three are temporary debugging hooks, feature flags for development, and project-specific validation that is opt-in. Plan around one condition the reference states: after you create or remove the flag file, Claude Code must be restarted for hooks to recognize the change.